The returns-analysis skill in Anthropic's anthropics/financial-services repository organizes its private equity returns work as a workflow of five steps. Step 1 gathers the deal inputs. Step 2 calculates base case returns. Step 3 builds sensitivity tables, and Step 4 runs a scenario analysis. Step 5 produces the output. The skill is part of the repository's valuation-reviewer agent plugin.